Ready-made templates give a developer a prepared starting point for a hosted agent on Claude Managed Agents. They are stored in `shared/managed-agents-quickstarts/` within the `claude-api` skill, and each file's stem serves as that template's name. Picking one is a matter of adding the name after the onboarding subcommand. For the template whose file stem is `deep-researcher`, the command is:

```
/claude-api managed-agents-onboard deep-researcher
```